**Claude flagged a strong correlation in my dataset, so I can report it as a finding, right?**

Not yet. What Claude flags in a correlation matrix built from your CSV in the Claude app is only a starting point. A striking cell has three possible explanations: a real relationship, a confound (another variable driving the pattern), or a quirk of this particular sample. On the chart, all three look identical. Follow-up prompts are how you tell them apart. Click the cell to open its scatter plot, for example, and ask Claude to split it by a third variable. Compare the result with your own understanding of the data, because you are the one who decides what holds up.